Workspace Billing is the Claude Platform workspace role that cannot be assigned manually. Members get it in all workspaces by holding the organization billing role. Organization admins inherit access in a similar way, receiving Workspace Admin in every workspace automatically. Organization users and organization developers inherit no such access to the workspaces you create and must be explicitly added to each one.